**Welcome note for an engineer taking over Claude usage reporting**

You now own the job that pulls token numbers for our Claude Console organization. It calls `/v1/organizations/usage_report/messages`, the usage endpoint of the Usage and Cost API. That API is legacy. It is supported for Console organizations, but new integrations should use the Usage and Cost Analytics API, which is in beta.

The endpoint tells us how many tokens the organization consumed, and it can break the total down by model, workspace, and service tier. Tokens arrive in four categories: uncached input, cached input, cache creation, and output.

Run this cURL command first. It returns one week of usage, day by day, split per model:

```bash
curl "https://api.anthropic.com/v1/organizations/usage_report/messages?\
starting_at=2025-01-01T00:00:00Z&\
ending_at=2025-01-08T00:00:00Z&\
group_by[]=model&\
bucket_width=1d" \
  -H "anthropic-version: 2026-10-21" \
  -H "x-api-key: $ANTHROPIC_ADMIN_KEY"
```

The reporting window lives in the query string, as the `starting_at` and `ending_at` timestamps. Change that pair to move the report: `starting_at=2025-01-08T00:00:00Z&ending_at=2025-01-15T00:00:00Z` with `bucket_width=1d` gives the following week. A bucket is the fixed interval that usage is added up in, so `1d` means daily totals.

Two headers go with the call. One is `anthropic-version: 2026-10-21`. The other is `x-api-key`, which carries an Admin API key here, because the endpoint is part of the Admin API. A key scoped to a single workspace won't work.

When you move the command into the job's code, add a third header that identifies the integration. Anthropic recommends it because it helps them understand usage patterns, and the form looks like this:

```text
User-Agent: YourApp/1.0.0 (https://yourapp.com)
```